# Questions to settle before building a bootstrap endpoint for the Claude Office add-in

**Which tool helps with the build?**
The `/claude-for-msft-365-install:bootstrap` command does. It belongs to the claude-for-msft-365-install plugin in Anthropic's anthropics/financial-services GitHub repository, and it assists admins in creating a bootstrap endpoint, the HTTPS service that supplies per-user MCP servers, skills and dynamic config to the add-in.

**What will Claude ask when the command runs?**
Its instructions have Claude first determine whether the user wants to understand the endpoint or is building one. A builder should be ready to say whether the handler is new or existing and which platform it uses: Lambda, Cloud Function, Express, Python or another. Scaffolding follows those answers.

**Does the config fit in extension attrs?**
Extension attrs are the other per-user channel, written with `az rest PATCH` for each user. On Anthropic's app they carry only eight listed keys, as flat strings of 256 characters or fewer. Arrays, nested values and base64 call for the endpoint, which can return any JSON.

**How quickly must changes arrive?**
Attrs refresh through the token cache and lag by about an hour. With an endpoint, the admin controls refresh through `bootstrap_expires_at`.

**Who handles authentication?**
Attrs rely passively on Entra token claims. An endpoint takes the active role and has to validate the JWT itself.

**Can the URL identify the user?**
No. The add-in expands `{{key}}` templates only in the `url` and `headers` values of an `mcp_servers` entry, and it uses every other value, `bootstrap_url` included, exactly as written. The validated Entra token is what distinguishes one user from another.